**Doesn't the Anthropic SDK handle all of the browser sandboxing?**

*I assumed that once I use the beta browser toolset class in the TypeScript SDK, the security side is covered. Is anything left for me?*

Half of the safety steps fall outside the SDK. In both TypeScript and Python, the SDK applies three of them, and it does so through the policies and the callable that you pass: the URL policy for `navigate`, confinement of uploads and downloads, and gating of consequential members with `confirm`.

The other three are up to your driver (the code that operates the browser) and your deployment: intercepting the browser's requests, putting an egress policy on the container, and isolating the browser host in a dedicated container or VM for each session.